An IT administrator at a trade association is asked to gather "whatever keys and IDs are needed" so that a contractor can put Zoom meetings inside the members' portal. The Zoom plugin in Anthropic's knowledge-work-plugins repository lists them in its preflight runbook for Meeting SDK Web Component View, under "Confirm Required Credentials":

- Meeting SDK app credentials, which are the Client ID and Secret.
- A Meeting SDK signature/JWT, generated by the backend.
- Meeting identifiers: `meetingNumber` and the password.
- A ZAK, the credential used for host start flows, when needed.

Two details shape her handover. The signature is backend-generated, so the contractor needs a backend piece that produces it. The ZAK is tied to host start flows, so she asks whether staff will start meetings as hosts from the portal.